Claude Haiku 5.5 (`claude-haiku-5-5`) offers a context window of 1M tokens. Its maximum output is 128K tokens, a limit that applies to the synchronous Messages API of the Claude API. On the input side the model accepts both text and images, and what it returns is text. A request can therefore combine a picture with written instructions and receive a written answer.